Improving the next release is the reason Anthropic's legacy-modernization plugin for Claude Code keeps usage counts. Every value in those counts is a whole number, and nothing a person typed is included: no prompts, no code, no paths, and no names of files or systems. The plugin that works this way is Code Modernization, installed from the `claude-plugins-official` marketplace under the name `code-modernization`.